**I expected an empty body from a DELETE. Does disabling a federation rule for a workspace return anything I can log?**

Yes, a successful call to the Claude API's Remove Federation Rule Workspace endpoint returns HTTP 200 with a JSON object of three fields:

```json
{
  "federation_rule_id": "federation_rule_id",
  "type": "federation_rule_workspace_deleted",
  "workspace_id": "workspace_id"
}
```

`type` is set to `"federation_rule_workspace_deleted"`. `federation_rule_id` holds the tagged ID of the workload identity federation rule, and `workspace_id` holds the tagged ID of the workspace you named in the delete request. Because removal through `DELETE /v1/organizations/federation_rules/{federation_rule_id}/workspaces/{workspace_id}` is idempotent, the request also succeeds when the rule had already been disabled for that workspace.